**Which plant figures stay internal in Claude for Manufacturing**

Logs, sample data, the gaps list, the config profile page, the setup summary and anything a customer sees are all off limits for labor, burden, margin and downtime rates. Priced downtime, the internal margin line and the cost-basis sheet may show them. The only permitted homes are the rates file or an `MFG_*` variable, which rules out any file that might be committed or passed between customers. Two figures fall outside these limits since many staff already see them in the ERP: standard cost and scrap costing basis. Step 10 of the `onboarding` skill sets these rules.